**Threat model: a mounted repository as a source of agent instructions**

*System.* A Claude Managed Agents session (beta, header `managed-agents-2026-04-01`) in a cloud sandbox mounts a repository through a `github_repository` resource. At session start, the platform scans the root `.claude/skills` directory and offers every skill there to the agent. No upload and no entry in the agent's `skills` array stands between a commit and the agent.

*Why it matters.* A skill's `SKILL.md` is a set of instructions for the agent. That places the repository inside the agent's trust boundary, the set of sources allowed to steer what it does.

*Who can inject a skill.* Anyone able to commit can add one or modify an existing one. That includes a contributor, a compromised dependency, and an external pull request once it is merged.

*What an injected skill can reach.* The platform loads it without a review step, and session tools such as `bash` and `web_fetch` give its instructions real effect.

*Primary controls.*

- Mount only repositories you trust.
- Review `.claude/skills` before mounting a repository that accepts outside contributions.

*Settings that affect exposure.*

- Discovered skills match what is checked out. The resource's `checkout` field (`Checkout` in C# and Go) picks a branch or commit, and without it the default branch is used. The review should cover the revision that the session will actually check out.
- Discovery relies on the `read` tool from the agent toolset. That tool is enabled by default, so an agent whose tools were never adjusted does load repository skills. An agent with `read` disabled loads none.